**What's the Google Cloud URL for listing a session's resources?**

*We're on the Anthropic-managed Google Cloud option. I can't work out where the project and workspace are supposed to go. Headers?*

Both go in the URL path. On Google Cloud (Anthropic managed), the beta List Session Resources call for Managed Agents is a GET request to:

```
https://claude.googleapis.com/v1/projects/$ANTHROPIC_GOOGLE_CLOUD_PROJECT/locations/global/workspaces/$ANTHROPIC_GOOGLE_CLOUD_WORKSPACE_ID/invoke/v1/sessions/$SESSION_ID/resources
```

Reading left to right, the host is `claude.googleapis.com`, the project follows `projects/`, the location is `global`, and the workspace ID follows `workspaces/`. After `invoke` comes the regular endpoint path, `/v1/sessions/$SESSION_ID/resources`. The Google Cloud example sends no `anthropic-workspace-id` header.